Older code that manages Claude API telemetry destinations (the endpoints where the API sends OpenTelemetry spans) can still receive beta-era field names such as `delivery_health.last_error`. That happens whenever the request carries this header:

```
anthropic-beta: telemetry-destinations-2026-08-11
```

Such requests are still accepted, including the ones made by Anthropic SDK and CLI releases from the beta period. A developer who wants to leave the beta stops sending the header and updates the code to read the new names that come back without it.